Ten minutes before a deadline, an accounts supervisor has a polished budget memo that an AI assistant drafted for her. It reads well, and she could forward it to the department heads without another look.

Anthropic's Claude Cowork Product Guide says to review before shipping. Its reasoning is stated plainly: "Claude Cowork accelerates your work; it doesn't replace your judgment." Users should read what Claude Cowork produces before sending it, publishing it, or acting on it. The guide singles out four kinds of content for particular care: numbers, names, citations, and anything with financial implications.

A budget memo touches most of that list. The supervisor therefore reads the whole draft, checks each figure against her spreadsheet, confirms that the names are correct, and looks at any cited documents before she sends it.